Working backward from `print(response.content)`: the response comes from awaiting `respond(to:)` on a `LanguageModelSession`, the session is built from a `ClaudeLanguageModel`, and that model gets its development key from the process environment.

```swift
let model = ClaudeLanguageModel(name: .sonnet5, auth: .apiKey(ProcessInfo.processInfo.environment["ANTHROPIC_API_KEY"] ?? ""))
let session = LanguageModelSession(model: model)
let response = try await session.respond(to: "Plan a 4-day trip to Buenos Aires.")
print(response.content)
```

If `ANTHROPIC_API_KEY` is unset, `?? ""` substitutes an empty string. The file must import `FoundationModels` and `ClaudeForFoundationModels`. This is the quick start of Claude for Foundation Models, the beta Swift package for Apple's Foundation Models framework.